**Reviewer briefing: design, comments and suppressions in the Anthropic SDK for Rust**

These review points come from the `CLAUDE.md` contributor file in anthropics/anthropic-sdk-rust.

**Structure.** Check that a new sibling has the shape of the existing ones, and that a shared helper was extended instead of copied into a feature's folder. A helper with a single caller should be inlined. When a PR extracts a helper, every existing caller moves to it in that same PR. Names describe what a thing means, not how it is built. Files are ordered by importance, with what a reader came for at the top and small internal helpers at the bottom. A new cache is justified only by a measured cost, and the PR gives the number.

**Suppressions and types.** A silenced checker deserves a question, because a suppression usually means that the code is doing something wrong. The code or its types should be fixed first, and a suppression that remains has to name its rule and have an obvious reason. The file puts type safety first. It accepts that going around the type system is occasionally necessary, while treating it as a usual sign that something should be restructured.

**Comments.** The default is no comment. One that is needed runs a line or two and states a non-obvious why. It never restates the code, narrates its history, records tracked work or notes what another SDK does. Public API does get a doc comment, updated when the behavior changes. Documentation belongs on the docs site, and the only documentation link in `README.md` is the one to that site.

**Statements about the API.** A claim such as "the API rejects X" must be checked against the official API docs before it appears in a comment, an error message or a PR. Third-party pages and bug reports are not accepted as evidence.